**Q: We're deciding how to receive Zoom events. In what situations does the Zoom plugin for Claude recommend WebSockets over webhooks?**

The plugin's `setup-zoom-websockets` skill gives four situations in which to choose WebSockets, a persistent connection that your application opens to Zoom:

1. Real-time, low-latency updates are critical.
2. Security is paramount. The skill's examples are banking, healthcare and finance.
3. You don't want to expose a public endpoint.
4. You need bidirectional communication.

These follow from the skill's comparison with webhooks, where Zoom connects to you with a one-time HTTP POST per event. WebSockets have lower latency, use a direct connection with no exposed endpoint, and are bidirectional. The cost is a more complex setup that involves an access token and a connection.